A second-year medical student asks her mentor whether software that screens patient records will make a doctor's judgment unnecessary. The mentor points her to what one physician who builds such software has said.

Justin Norden, MD, founder of Qualified Health, holds that his company's system amplifies clinical judgment and does not replace it. In Anthropic's case study on Qualified Health and the University of Texas System, he framed the limit as one of volume: "I could spend hours looking through charts and find things to worry about. But you can't do that on 10,000 patients." In his account, the system enables clinicians to apply their expertise at a scope that was previously impossible. The platform, built with Claude Sonnet 4.5, surfaces patients who meet guideline-based criteria in clinicians' workflows, and the clinicians review them.